**What does the error part of a deployment run look like when I use Run Deployment Now on the Claude API? I'd like to know what to log.**

In the example response of the beta endpoint `POST /v1/deployments/{deployment_id}/run`, `error` is an object with two members, `message` and `type`:

```json
"error": {
  "message": "message",
  "type": "environment_archived_error"
}
```

Here `"message"` is placeholder text, and `"environment_archived_error"` is the error type shown in the example. Note that this object sits inside the body of the example 200 response. That body is a `BetaManagedAgentsDeploymentRun`, which records whether session creation for one deployment execution succeeded or failed.